A made-to-measure tailor's order service reuses one `Measurements` class across its inputs. The generated schema defines it once and points to it elsewhere, and the assistant's tool declaration is refused.

Claude Managed Agents (beta) rejects reference keywords such as `$ref` anywhere in a custom tool's `input_schema`, however deeply nested. Generators such as Pydantic factor shared schemas into `$defs`, so tools that a self-hosted sandbox worker wraps from an MCP (Model Context Protocol) server can run into this. Inline those schemas before you declare the tool.

Rejected:

```json
{
  "type": "object",
  "properties": { "fit": { "$ref": "#/$defs/Measurements" } },
  "$defs": {
    "Measurements": {
      "type": "object",
      "properties": { "chest_cm": { "type": "number" } }
    }
  }
}
```

Inlined:

```json
{
  "type": "object",
  "properties": {
    "fit": {
      "type": "object",
      "properties": { "chest_cm": { "type": "number" } }
    }
  }
}
```

Repeat the definition at every place that pointed to it.